`sk-ant-admin01-...` marks an Admin API key, and the Compliance API's chat, file, project and attachment endpoints answer such a key with 403 Forbidden. These endpoints, which serve Claude Enterprise organizations only, accept a Compliance Access Key instead. That key type starts with `sk-ant-api01-...` and is created in claude.ai. No other kind of key is granted the `read:compliance_user_data` and `delete:compliance_user_data` scopes that the endpoints rely on.